A veterinary booking site built in Ruby wants an agent's commands to execute on the site's own servers. Searching the Ruby SDK for a ready-made loop that fetches jobs and runs tools turns up nothing.

For Claude Managed Agents (beta) self-hosted environments, that loop is `EnvironmentWorker`, with a mid-level poller for claiming work. These helpers ship in three SDKs: Python, TypeScript and Go. Ruby does not have them, nor do Java, PHP, C# or Rust.

The team can write the worker in one of the three supported languages, or run the `ant` CLI with `ant beta:worker poll`. The CLI worker does not mount memory stores, so an agent that needs them calls for `EnvironmentWorker`. Neither route is supported on Claude Models on Google Cloud (Anthropic managed), where a custom worker must call the Environments Work endpoints directly.